The private equity plugin is one of the add-ons in the open-source financial services plugin set for Cowork. It sources and screens deals, runs due diligence checklists, drafts IC (investment committee) memos, and monitors portfolio company KPIs (key performance indicators). The financial analysis core plugin should be installed ahead of it, as the core provides shared tools and data connectors. Its AI-generated analysis should always be reviewed by a qualified professional before it is used in decision-making.